An email-drafting plug-in sends easy requests to one Claude model and harder ones to another within the same thread. Since that router shipped, cached reads sit near zero.

To confirm the cause, turn on cache diagnostics in the Claude Messages API by passing the prior response's `id` as `diagnostics.previous_message_id`. When `cache_miss_reason` has a `*_changed` type (`model_changed`, `system_changed`, `tools_changed` or `messages_changed`) and `usage.cache_read_input_tokens` is low or zero, the request changed, and the fix is to address the cause that `type` names. The `diagnostics` value here might look like this:

```json
{
  "cache_miss_reason": {
    "type": "model_changed",
    "cache_missed_input_tokens": 41850
  }
}
```

The prompt cache is per-model, so hold the model constant within a cached conversation. Only the earliest divergence is reported, and later ones might be hidden behind it, so check again after fixing.